Using Claude first and paying afterward, through one usage invoice per month, is the pattern for organizations that don't prepay credits. Each invoice covers what was actually consumed in its billing period, and the account manager is the person to ask about it. This monthly billing in arrears is how usage is charged on a sales-assisted Claude Enterprise plan.